**Telling sub-agents how their output will be used**

Each sub-agent analyzing one Apple earnings document can be told that its results are only part of the answer and will be merged with extractions that other agents make from the remaining quarters. Headed parts then organize what it reports: identification of the document, total net sales, sales by category such as iPhone and Services, sales by reportable segment such as Americas and Japan, and key contributors to changes. Claude Opus 5.5 produced this design in the sample prompt for Claude Haiku 5.5 shown in the Claude Cookbook's "Using Haiku as a sub-agent."